**Can people reading our Mintlify docs ask questions instead of hunting through pages?**

Yes, through the Mintlify Assistant. Mintlify is a platform for creating and sharing documentation, and its assistant, which is powered by Claude, lets readers ask questions about a company's docs. The answers link to the pages behind them, so a reader can open the documentation that an answer came from. Mintlify's listing on the Claude Marketplace calls this capability "Assistant answers" and says that every answer stays grounded in the company's own docs and API specs.